An engineer at a logistics company has an agent that calls both its own tools and tools exposed through MCP servers. He asks a practical question: if approval is handed to the server, what actually happens to each call, and when does a person still get involved?

Under the auto permission policy in Claude Managed Agents, announced on September 10, 2026, there are three possible outcomes for every call. The server evaluates each agent tool call or MCP tool call and then runs it, denies it, or pauses for the user's approval. The purpose is to let the agent keep moving on routine work. The pause is for cases where the server can't decide, and at that point the engineer's approval is needed. The evaluation covers agent tools and MCP tools alike.